Before recreating a scheduled task in Claude Cowork, look at your existing scheduled tasks, because the original may still be running. Tasks that had already moved to the cloud continue, whereas those remaining on your computer halt. The event that causes this split is the shutoff of Dispatch, the retired limited beta, for your account, and it applies to tasks you created in Dispatch.